**Video works on Safari 14 with the Zoom Video SDK for Web, so I assume screen sharing does too?**

No, Safari is treated differently for screen sharing. In the browser compatibility table of the Zoom plugin's Video SDK web reference (anthropics/knowledge-work-plugins), Safari is listed as supported at 14+ for video and audio, but its screen share entry reads 15+ and is marked with a warning symbol instead of a check mark. The reference's Safari notes add that screen sharing requires macOS 15+. In the other three browsers, screen sharing is marked as supported at the same minimums as video and audio: Chrome 80+, Firefox 75+ and Edge 80+.